**What comes back when a client asks a server for instructions**

Priya is writing a client application that connects to a colleague's Model Context Protocol (MCP) server. The server offers ready-made instructions for summarizing meeting notes, and she has started sketching code to reshape whatever it sends into a conversation for Claude.

Those ready-made instructions are MCP prompts, and they already arrive in conversation form. An MCP prompt defines a set of user and assistant messages that clients can use directly. When Priya's client requests the prompt, the server returns a list of messages, and that list can be sent straight to Claude.

On the server side, a prompt function written with Python's FastMCP states this in its return type:

```python
def format_document(
    doc_id: str = Field(description="Id of the document to format"),
) -> list[base.Message]:
    # Return a list of messages
```